Create Skill Version, the beta Claude API endpoint at `POST /v1/skills/{skill_id}/versions`, accepts three headers that are each marked optional:

- `anthropic-version`, a string
- `anthropic-beta`, an array of AnthropicBeta values
- `anthropic-workspace-id`, a string

They accompany the form-data body that carries the skill's files. A sample value for the first header is `anthropic-version: 2026-10-21`.